Comparing two agent prompts fairly is impossible for a team behind a tax-form calculator, because teammates keep merging and each trial starts from different code. Their workaround is to ask the agent to switch commits as its first action.

The `checkout` field of the `github_repository` resource in Claude Managed Agents (beta, header `managed-agents-2026-04-01`) sets the starting ref at session creation. In C# and Go it is spelled `Checkout`. For repeatable trials, they pin a commit in the Python `resources` entry, replacing the dots with the real SHA:

```python
{
    "type": "github_repository",
    "url": "https://github.com/org/repo",
    "authorization_token": "ghp_your_github_token",
    "checkout": {"type": "commit", "sha": "..."},
}
```

When a named branch is wanted instead, the value is `{"type": "branch", "name": "main"}`. The field is optional, and leaving it out checks out the repository's default branch.